**Q: I wrote "Helps with PDFs." as my Agent Skill's description. It's short and accurate, so why did my teammate flag it?**

That line is a poor `description` for a `SKILL.md` file because it doesn't say what the skill actually does with PDFs or when an agent should use it. Compare it with a good version for the same skill:

```yaml
description: Extracts text and tables from PDF files, fills PDF forms, and merges multiple PDFs. Use when working with PDF documents or when the user mentions PDFs, forms, or document extraction.
```

The stronger text lists concrete functions (extracting, filling forms, merging) and then gives the trigger in a "Use when" sentence. It also contains keywords such as "forms" and "document extraction" that help agents identify relevant tasks. Agent Skills descriptions can run to 1024 characters, so there is room for that detail.